**Running Adobe journey reports from inside Claude**

Someone who wants to run reports on their own metrics, dimensions and segments while working in Claude has a marketplace entry aimed at that job. It offers direct access, within Claude, to the data the person holds in Adobe Customer Journey Analytics. The entry is titled Adobe Customer Journey Analytics, and its address in the Claude marketplace is claude.com/marketplace/plugins/adobe-cja.